Teams that want Claude connected directly to Port's context lake and software catalog can find a plugin for that purpose in the Claude marketplace. Its tagline reads "Search your context lake and safely run actions." The plugin is called Port IO, and its listing is at claude.com/marketplace/plugins/port-io.